**Where `select:pageUp`, `select:pageDown`, `select:first` and `select:last` bindings apply**

These four actions from Claude Code's `Select` keybinding context page through a list or jump to its ends, and how far your custom bindings reach depends on the list. List panels such as `/skills`, `/mcp` and `/tasks` apply your bindings for all four. Most other lists apply your `select:first` and `select:last` bindings, and there the PageUp and PageDown keys page through the options.